An astronomy club's sky-events app wants a side-by-side trial on `claude-opus-5-6`: one build where Claude reads every result it finds, another where a bit of code trims results first. The developer plans to maintain two tool versions for this.

One version is enough, because every version of Claude's web search tool accepts `allowed_callers`. The value `["direct"]` has Claude call the search itself. The value `["code_execution_20260120"]` has it search from code execution through dynamic filtering, and that is the default on `web_search_20260209` and later.

```python
direct = [{"type": "web_search_20260318", "name": "web_search", "allowed_callers": ["direct"]}]
filtered = [{"type": "web_search_20260318", "name": "web_search"}]
```

Dynamic filtering needs `web_search_20260209` or later and is available with Claude 4.6 and later models and Claude Mythos Preview. On those versions, models without programmatic tool calling require `["direct"]`, or the API returns a 400 error.